How much of Google the Claude Console app can reach is chosen by the administrator who allows it for Claude Models on Google Cloud (Anthropic managed) in the Google Admin console. Access to unrestricted services only, meant for organizations with no restricted Google services, is called **Limited**. Access to every service, restricted ones included, puts no cap at the three requested scopes (`openid`, `email`, `https://www.googleapis.com/auth/claude.api`) and is reserved for cases where **Specific Google data** and **Limited** are both unusable. That broadest **Access to Google data** option is **Trusted**.